`/mnt/memory/` holds memory stores in Claude Managed Agents (beta), whichever environment type a session uses. In a cloud environment, Anthropic mounts the stores at that path. In a self-hosted sandbox, they are downloaded there and kept in sync by the worker, the program you run to execute tool calls. On Claude Platform on AWS and Claude Models on Google Cloud (Anthropic managed), memory stores work only for sessions in a cloud environment.